**Reference card: price of one modified request, by Claude model**

The amounts below are the prompt side of a single Claude Messages API request, calculated from its `usage` fields at list prices. Anthropic measured them in October 2026 on a conversation of about 101,000 tokens already held in the 5-minute prompt cache, with adaptive thinking and no tools.

| Change | Claude Fable 5.1 | Claude Opus 5.5 | Claude Sonnet 5.5 |
| --- | --- | --- | --- |
| System prompt edit | $1.26 | $0.50 | $0.25 |
| Mid-conversation system message | $0.026 | $0.020 | $0.010 |
| Top-level effort change | $1.02 | $0.41 | $0.20 |
| Per-message effort change | $0.025 | $0.020 | $0.010 |

The first two rows are two ways of adding 25 tokens of text. The last two are two ways of changing effort, the setting that exchanges cost for intelligence: for the request as a whole, or on a message.

**Claude Haiku 5.5.** Its requests carried more than 100,000 prompt tokens and were therefore billed at its long context prices. The system prompt edit came to $0.063, the top-level effort change to $0.052, and a plain cache read of the conversation to $0.005.

**How often the rewrite happened.** On all four models, the request that followed a top-level effort change read the newly cached prefix. The same was true after a mid-conversation system message and after 25 tokens were added to the end of the system prompt. A new status line at the front of the system prompt behaved differently: it caused the full prompt to be written again.

**Caution.** Each request returned an earlier thinking block with `prefix_mismatch_behavior` unset, and the edits were accepted. The same system prompt edit can get a 400 error on the Claude API on all four models.